Picture a terminal tool that prints a banner made of text characters at startup, with its agent running on the beta Claude Managed Agents feature. The product should keep its own branding, so the banner cannot carry Claude Code's. Anthropic's branding guidelines for partners disallow two kinds of visuals: Claude Code-branded ASCII art, and visual elements that mimic Claude Code.